Independent film distributors upload dialogue to a subtitle-polishing tool, and its developer wants each distributor's Claude organization to cover the cost. The backend calls the Claude API as the app's operator service account rather than with the distributor's own access token.

Linked billing, a beta feature of Claude Platform, handles this. The request sets `bill_to: "user_profile"` in `billing_policy` and carries two headers:

- The `user-profiles-billing-2026-10-01` beta header. Without it, the response is a `400 invalid_request_error` that has no error code.
- `anthropic-user-profile-id`, holding the ID of the user profile that the distributor is linked to. Without it, the response is 400 `user_profile_required`.

The two failures tell the developer which header went missing. A request made with the distributor's access token wouldn't need `anthropic-user-profile-id`, and only requests that send `billing_policy` need the beta header. Parameters can change during the beta.